`zoom-rtms` is a skill in the partner-built Zoom plugin for Claude, kept in the GitHub repository anthropics/knowledge-work-plugins at `partner-built/zoom-plugin/skills/rtms/SKILL.md`. It is a reference skill for Zoom Realtime Media Streams (RTMS). Its description says to use it after a request has been routed to a live-media workflow, when the work involves processing real-time audio, video, chat, transcripts, screen share, or contact-center voice streams.